**Questions and Answers: Upgrading a React Native App That Uses the Zoom Meeting SDK**

These answers reflect the version drift guidance in the Zoom plugin, a partner-built Claude plugin in Anthropic's knowledge-work-plugins GitHub repository. They apply to the Meeting SDK's React Native wrapper.

*How often should option names be checked?*
On each wrapper upgrade. The plugin advises reconfirming the names every time the wrapper moves to another version.

*What about the numeric meeting codes that are returned?*
The Zoom plugin says to treat returned numeric meeting codes as versioned behavior. An app that branches on such a number is relying on something the guidance ties to the version.

*Does the framework itself need a second look?*
Yes. Two framework items are to be reconfirmed: the React Native framework compatibility window and the Expo support status.

*Which tests does the upgrade checklist ask for, and in what order?*
Step 4 of the five-step checklist is re-running smoke tests, meaning short checks of the basic path. The sequence is:

```
init -> isInitialized -> join/start -> cleanup
```

Initialization comes first, `isInitialized` follows it, join/start comes third, and cleanup ends the run.

*Why repeat these checks on an app that already works?*
The plugin's stated reason is that the wrapper and the native SDKs evolve. Its advice on option names, meeting codes, React Native compatibility and Expo support is all given on that ground.